**Comparing tool groups in the Roboflow plugin for Claude**

The Roboflow plugin connects an AI agent to Roboflow for computer vision work. Its Claude marketplace listing names tools by identifier, and many identifiers share a prefix. Four such groups are compared below.

| Group | Prefix | Names listed | Identifiers |
|---|---|---|---|
| Agent | `agent_` | 4 | `agent_chat`, `agent_conversation_get`, `agent_conversations_list`, `agent_workflow_publish` |
| Annotation | `annotation_` or `annotations_` | 4 | `annotation_batches_get`, `annotation_batches_list`, `annotation_jobs_create`, `annotations_save` |
| Auto-labeling | `autolabel_` | 2 | `autolabel_start`, `autolabel_job_get` |
| Device | `devices_` | 12 | `devices_create`, `devices_get`, `devices_list`, `devices_get_config`, `devices_get_config_history`, `devices_get_default_config`, `devices_update_config`, `devices_get_events`, `devices_get_logs`, `devices_get_telemetry`, `devices_streams_get`, `devices_streams_list` |

The device group is the largest of the four. Its twelve names outnumber the agent, annotation and auto-labeling groups combined, which come to ten. Auto-labeling is the smallest, with two.

A naming pattern recurs across the groups: a name ending in `_get` often has a partner ending in `_list`. Among the agent tools the pair is `agent_conversation_get` and `agent_conversations_list`. The annotation tools pair `annotation_batches_get` with `annotation_batches_list`. The device tools have two such pairs, `devices_get` with `devices_list` and `devices_streams_get` with `devices_streams_list`. The auto-labeling names break the pattern, since `autolabel_job_get` sits beside `autolabel_start`.

The word `create` closes one name in each of two groups, `annotation_jobs_create` and `devices_create`. Within the annotation group, `annotations_save` is the only identifier that starts with the plural form.